**Q: I'm new to MCP events. What is my agent supposed to do when it sees `truncated: true`? Can it just ignore it?**

Usually it should not. In the MCP Events extension (SEP-3415, created 2026-10-05), the flag says the server started delivery later than your cursor, the opaque marker of your position in the event stream. Clients SHOULD treat it as a possible gap, for example by fetching authoritative state again with tools if the missed events matter. Clients SHOULD also persist the fresh cursor that arrives with the flag.

One exception exists. Some event types do not support replay, and their `cursor` is always `null`. For those, `truncated` SHOULD be `false` and clients SHOULD ignore it, because there is no position to have advanced past.